An investor reviewing carbon removal businesses notices that some finish their work long before they get paid. He asks what causes such a gap and whether it carries other costs.

Charm Industrial faced this before it adopted Claude, according to Anthropic's case study on the company. Its carbon audits took three to six months. Work completed in January would therefore not bring in revenue until mid-year. The traditional way of handling Charm's data created this bottleneck, and it had a second cost. Because data was collected and processed by hand, errors risked being found late, and corrections were then difficult and costly. Charm tracks tens of thousands of data points per ton of carbon removed, all of which must be verified before a carbon credit is certified.